**The MCP tunnel proxy's blind spot for untrusted certificates**

The proxy in a Claude Enterprise MCP tunnel stack can't detect a server certificate that the tunnel doesn't trust. With such a certificate in place, the stack appears healthy even though each request fails. For teams that use their own certificates, the consequence is a firm rule: every server certificate that you issue gets checked before it is deployed.